**The `ant beta:memory-stores:memories` subcommands**

`ant beta:memory-stores:memories` is the command group in the `ant` CLI for individual memories in a Claude Managed Agents memory store, a beta feature that persists agent information across sessions. `create` adds a memory at a path without overwriting. `update` modifies an existing memory by ID. `retrieve` returns the latest version of one memory.

```text
ant beta:memory-stores:memories create
ant beta:memory-stores:memories update
ant beta:memory-stores:memories retrieve
```